Committed throughput on the Claude API runs out sooner when traffic is kept in the US. A customer with a Priority Tier commitment who consumes 200,000 tokens on US-only inference sees 220,000 tokens drawn from committed TPM (tokens per minute), since each token counts as 1.1. The cause is `inference_geo: "us"`, available on Claude 4.6 and later models: its 1.1x pricing multiplier also sets the burndown rate, consistent with how multipliers such as prompt caching are treated.